**Getting Claude Code to plan first**

*Question:* For bigger changes I don't want Claude Code jumping straight into the work. Can I make it lay out its approach beforehand?

*Answer:* Yes, that is what `/plan` is for. It has Claude write a plan before starting the work, either in plan mode or in a sidebar. You can run it with nothing after it, or add a description so that planning starts with a particular task:

```
/plan fix the auth bug
```

The full syntax is `/plan [open|description]`. The word `open` is the other accepted argument, and in a local terminal session it opens the session's plan. The command is only recognized at the start of your message.